Before dismissing a team of models while trimming the cost of a Claude-powered app, look at the model doing the work. If the app must run a cheap or non-Claude model there, having the strong model write one plan at the start and stay out of the run afterward can pay. If that working model is genuinely weak, advisor models pay below the lead's tier, though only down to a floor. These two executor-based exceptions justify a task-shape preflight in an eval-driven cost search, where multi-model designs are otherwise usually rejected.